A moving company's quote assistant runs on the Claude API, and its developer has drafted a speed-test grid by copying one list of settings under every model name, older models included.

The grid for a model x effort x thinking sweep is built per model instead. Each model gets every effort level that it accepts and the thinking settings that it accepts, out of on, off and up-front thinking off. The developer reads these from the current Models Overview, Effort Parameter and Thinking documentation.

The model list has its own rule: every model in the current generation that the account can call. An older model joins only if the project runs one now or the user asks for it. Unless either applies to the quote assistant, the older rows leave the grid.